**`create_outcome_unknown` makes a resend safe**

`create_outcome_unknown` means the Claude Tag API couldn't confirm that it added a credential to a Bundle. The status is `503`, and the message states the remedy:

```text
the credential may or may not have been stored; send the request again, which adds no duplicate
```

Send the add request again; doing so doesn't create a second credential. The API is in beta and available to Claude Enterprise organizations only.